White text on a yellow box in a pitch deck template is meant as a signal: the colors are deliberately distinct to say "replace me." Filling in the data while keeping that light-on-colored scheme produces a slide that is hard to read, since finished production slides typically show body content as dark text on a light background. The pitch-deck skill in the Pitch Agent plugin of Anthropic's financial-services repository warns Claude against this mistake and labels it the anti-pattern of inheriting placeholder contrast.